**How long session transcripts last when tools run on your hosts**

A transcript from a Claude Managed Agents session stays stored until you delete it, since sessions are stateful resources. This holds even when the agent's tool calls execute on machines you operate. Zero data retention, abbreviated ZDR, does not apply to this setup, apart from self-hosted Managed Agents covered by Legacy ZDR. The setup in question is the beta feature called self-hosted sandboxes, which is listed as not eligible for ZDR.